A procurement manager at an architecture firm has been asked to get Claude for designers, project managers and office staff. The IT team wants employees to use their existing company login and wants settings that administrators manage. Finance prefers to see the cost arrive through AWS.

Claude Enterprise in AWS Marketplace covers this list. Anthropic's on-demand webinar "Enterprise Transformation with Claude on AWS: Paths to Production" presents it as the full product, with SSO (single sign-on, one company login used across tools), admin controls and native integrations. Both seats and usage are billed through AWS.

Each request has its match: SSO answers the login question, admin controls go to IT, and finance finds the seat and usage charges billed through AWS. The manager's step is to roll out Claude Enterprise in AWS Marketplace, one of the four paths to Claude on AWS in the webinar.